Turning off body substitution on an existing environment-variable vault credential in Claude Managed Agents does not require restating the header setting. A field left out of the update keeps its current value, which differs from creation, where a field missing from the provided object becomes `false`. A session already in progress picks up the change at its next operation. The update to send sets `injection_location` to `{"body": false}`.